**Q: What valuation methods does the initiating-coverage skill use?**

Three, all in Task 3 (Valuation Analysis). The initiating-coverage skill belongs to the equity-research plugin in Anthropic's financial-services repository on GitHub, and it builds an equity research initiation report through five separate tasks. Task 3 values the company with a discounted cash flow (DCF) analysis, with comparable companies, and with precedent transactions. The DCF and the comparables are always part of the work, while precedent transactions are included only if applicable. The process tells Claude to verify that the financial model is accessible, load the detailed instructions in `references/task3-valuation.md`, run the valuation workflow and deliver the analysis.